Catering orders need a headcount of at least ten, so the developer of an event-catering bot puts a lower bound on that parameter of a Java class that Claude can call. A unit test that only assembles the request, with no network call, fails with an `IllegalArgumentException`.

This is the default behavior of the Anthropic Java SDK. On the builder of the beta `MessageCreateParams` class, `addTool()` accepts a tool class, and the SDK derives a JSON schema from it and validates that schema locally. Anything the check disallows raises the exception, and `minimum` is one such thing. A `Map` field, `pattern` and `default` are rejected as well.

The local rules are close to the subset of JSON Schema that the Claude API supports, but the two are not identical. To leave one tool's check to the API, pass `JsonSchemaLocalValidation.NO` as a second argument to `addTool()`.